# Secondary Sources in the reg-feed-watcher Catalog

The reg-feed-watcher skill, part of the regulatory-legal plugin in Anthropic's claude-for-legal repository, draws on a Regulatory Source Catalog that separates primary sources from secondary ones. A primary source is the regulator itself. A secondary source is a commentator, aggregator or law firm that summarizes what regulators publish.

The catalog's rule for the second group reads: "Treat content from these sources as leads, not authority." When a commentator reports that "the FTC issued X", the reader is expected to find X on ftc.gov and only then rely on it. Items pulled from these feeds carry the tag `[secondary source]` in the digest.

For privacy news, the catalog rates the IAPP Daily Dashboard (`https://iapp.org/rss/daily-dashboard/`) as having the highest signal-to-noise for privacy teams. It is a curated RSS feed of global privacy and AI governance news that needs no authentication, although some items are paywalled. The Future of Privacy Forum publishes a WordPress RSS feed at `https://fpf.org/feed/` with privacy commentary, state law trackers and reports.

Two entries aggregate law firm alerts. Lexology (`https://www.lexology.com/account/rss`), owned by LBR, requires a free account and lets users build feeds by topic and jurisdiction. JD Supra (`https://www.jdsupra.com/legal-news/rss-law-feeds.aspx`) needs no authentication and offers multiple topic feeds, but the catalog calls it broader and noisier than Lexology.

Legal technology is covered by two RSS feeds. Artificial Lawyer (`https://www.artificiallawyer.com/feed/`) reports legal tech and AI regulation news, and Bob Ambrogi's LawSites (`https://www.lawsitesblog.com/feed`) covers legal tech along with the regulation of legal AI. The catalog's URLs were verified as of May 2026, and it warns that feed URLs change.